Priya is building a status panel for an agent that hands research work to helper agents. Some helpers run while the user keeps working, some were started by other helpers, and her panel shows them all as one flat list. She has been guessing each helper's position from the order in which events arrive.

The Claude Agent SDK for TypeScript reports this in the event stream. Version 0.3.238 added two fields to the `task_started` events for subagent tasks: `is_backgrounded` and `spawn_depth`. Priya can read `is_backgrounded` to separate background subagents from the others and `spawn_depth` to indent each row. The `is_backgrounded` field also appears on background Bash tasks, so background shell commands can get the same badge. `spawn_depth` was added for subagent tasks, and her panel needs version 0.3.238 or later to see either field.